Latency levers, the changes that can shorten the wait in a Claude application, are not the same everywhere: which ones are available differs by platform. Control over them also varies. When a project runs on a framework such as the Agent SDK or Managed Agents, the framework sets many of the levers, so the ones that the application's code controls need to be identified.